# Triage reference: 400 errors after upgrading to Claude Fable 5.2 or Claude Mythos 5.2

A Messages API request that worked on the 5.1 models can return a 400 error on Claude Fable 5.2 or Claude Mythos 5.2. Three causes are worth checking.

**Does `tools` contain an entry of type `computer_20251124`?** Both models reject this earlier computer use tool on every platform but Amazon Bedrock, which still accepts it. On the other platforms, declare `computer_toolset_20260801` and adapt the agent loop to the toolset.

**Does the request use the advisor tool?** With this beta tool, the executor is the model serving the request and the advisor is the model that advises it. Executors on Claude Fable 5.2 or Claude Mythos 5.2 take only those same two models as advisors. An advisor left on Claude Fable 5.1 or Claude Mythos 5.1 triggers the error. Set the advisor's `model` to `claude-fable-5-2` or `claude-mythos-5-2`, and do it in new conversations, because the change edits `tools`.

**Did `system`, `tools`, or an earlier message change mid-conversation?** The prefix check fails when such an edit is followed by sending thinking blocks back, and the request gets a 400. For Claude Mythos 5.2 on Amazon Bedrock, this is a breaking change from Claude Mythos 5.1. If your code makes these edits, run the prefix check test against `claude-mythos-5-2`.

On Claude Fable 5.2, `prefix_mismatch_behavior` decides what a failed check does in production:

| Value | Result | Watch |
|---|---|---|
| `"error"` (default) | 400 error | The 400 errors |
| `"drop_block"` | Affected blocks are dropped and the request continues | `input_transformations` entries |

Use `"drop_block"` only until the edits are fixed, since dropped blocks can increase output tokens. It requires the `thinking-binding-controls-2026-08-01` beta header.